An application moved from OpenAI to Claude for evaluation might check each reply for a dedicated refusal value or for audio data. Neither check turns anything up when the OpenAI SDK talks to the Claude API through Anthropic's compatibility layer. The two fields concerned, `choices[].message.audio` and `choices[].message.refusal`, stay empty on every response. Claude's text arrives in `choices[].message.content`, which has full support.